A `user.custom_tool_result` event returns the output of a custom tool call to a Claude Managed Agents session. The application sends it through `POST /v1/sessions/{id}/events`, where `{id}` is the session's ID. A session can be blocked on this event, in which case it sits idle with `stop_reason: requires_action`. The same stop reason also appears when a session is blocked on `user.tool_confirmation`, the separate event that approves or denies a paused tool call.